`GET /v1/organizations/plugins/{plugin_id}/versions/{version}/content` in the Claude Enterprise Plugins API returns a version's archive regardless of the result of its content scan. Versions withheld from members therefore remain available for inspection. The `.zip` comes back exactly as it was stored. When the plugin is organization-owned and sits in a `manual` marketplace, that same archive can be uploaded unchanged as a new version, as long as it satisfies the upload requirements currently in force.